**Do last quarter's scores still count?**

A spreadsheet holds the pass rates that a financial-modeling copilot earned on 200 test tasks with Claude Fable 5.1. The product lead wants to ship Claude Fable 5.2 on the strength of those numbers.

Those scores describe the old model. Migrating to Claude Fable 5.2 includes rerunning your evals, with an effort sweep: the same tests run at several effort levels, starting at the default, `high`. Effort matters because adaptive thinking is always on in Claude Fable 5.2, and the effort parameter controls thinking depth. At `high` and above, Claude Fable 5.2 thinks before almost every reply, so easy requests may warrant a lower level if they take too long or cost too much. On long multistep tasks, though, Claude Fable 5.2 more often ends a turn before the work is done at `low` and `medium`.